Watching each turn of a Claude tool loop as it is produced

A Python application may want to handle Claude's output event by event while the SDK still calls its tools for it. No hand-written loop is needed, because the beta tool runner in the Claude API's Python SDK supports streaming. The outer loop receives one stream per turn, an inner loop reads that turn's events, and the complete message for the turn comes from `stream.get_final_message()`. The switch that enables this is the `stream=True` argument.

```python
for stream in client.beta.messages.tool_runner(..., stream=True):
    for event in stream:
        print(event.type)
    turn = stream.get_final_message()
```